**Separating Claude's reasoning from its answer in Python**

To show the reasoning apart from the answer, your code needs the right attribute for each kind of block in a Claude response produced with thinking on. Answer text lives in `.text`. Reasoning lives in `.thinking`, next to a `.signature`. Redacted thinking is reached through `.data`.

```python
answer = [b.text for b in response.content if b.type == "text"]
reasoning = [b.thinking for b in response.content if b.type == "thinking"]
redacted = [b.data for b in response.content if b.type == "redacted_thinking"]
```

In the Anthropic Python SDK, the check that tells them apart is the `type` of each item in `response.content`.